`agent_toolset_20260401` is the prebuilt toolset of Claude Managed Agents, and it provides eight built-in tools. They are `bash`, `read`, `write`, `edit`, `glob`, `grep`, `web_fetch` and `web_search`. Together they let an agent run shell commands, work with files on the local filesystem, match file patterns, search text, fetch URLs and search the web.